**Q: We changed the model ID to `claude-opus-5-6`, ran our Messages API test suite and got zero 400 errors. Migration finished?**

Not necessarily, because several Claude Opus 5.6 changes show up in requests that succeed. From Claude Opus 5, 4.8, 4.7, 4.6, 4.5, Claude Sonnet 5.5 or Claude Sonnet 5, default effort falls from `high` to `medium`. Thinking summaries arrive only once reasoning ends. A low `max_tokens` can cut off a compaction (beta) summary. The model gets no warning before context editing (beta) clears tool results, and a reply to a tool result might lack a `text` block. From Claude Opus 4.6, 4.5 or 4.1, the same text can take up to about 35 percent more tokens, and the image limits are higher. Check each one that applies to your starting model.